**More log detail or a longer drain on an MCP tunnel proxy**

Logs that say too little call for `log_level: debug`; left unset, verbosity is `info`, and `warn` and `error` are the other choices. Requests that need more than 30 seconds to finish during a graceful shutdown call for a larger `shutdown_timeout`, whose default is `30s`. Both fields are optional in the proxy of MCP tunnels on Claude Platform (research preview). No default exists for the listening address and port (`listen_addr`), the server certificate path (`tls.cert_file`), the private key path (`tls.key_file`) or the upstream map (`routes`), so all four must be supplied.